**The thinking block history check in the Messages API**

The thinking block check runs whenever a request sends a thinking block back: the API verifies that the system prompt, tools, and messages preceding the block are unchanged. Claude Opus 5.6 treats a failure as an error by default, returning a 400 that says "bound to a different conversation". An identical request might go through on Claude Opus 5.5. Two less obvious causes can trip the check: omitting an empty thinking block from the history, and an MCP server whose tool list has changed. Introduce system prompt or tool changes in new conversations.